**Q: I've built on Bubble for a while and I'm curious how deep Claude can go. Does the Bubble MCP have tools for data and logic, or just for screens?**

It covers data, logic and API connections too. The Bubble MCP is the beta connection that lets Claude build in your Bubble account, and its tools in the Claude marketplace include these, grouped here by what their names suggest.

Data:

```
create_data_type
create_field
create_option
bulk_create_things
```

Logic:

```
create_event
create_action
create_conditional
create_custom_state
create_global_expression
change_workflow_item_type
```

API connections:

```
create_api_call
create_api_collection
```

Bubble says you can ask Claude to connect your app to other services, like Stripe or your own API.